**`reload cert failed` with nothing after it**

`reload cert failed` is a message in the `mcp-proxy` log of a Claude Enterprise MCP tunnel that you may see after renewing your own server certificate. Read what comes next. If no reload (`TLS certificate reloaded`) follows the message, the proxy hasn't switched and is still serving the old certificate. The remedy is to correct the certificate files, `tls.crt` and `tls.key`, that were written to the install.